**Decision guide: does an Amazon Ads task fall within Amazon Ads by Markifact?**

An advertiser who wants to handle Amazon Ads from inside Claude can check a task against what the Claude marketplace listing for the Amazon Ads by Markifact plugin describes. The plugin offers Markifact's Amazon Ads MCP, the component that the listing credits with carrying out the work. Four questions cover the listing's claims.

1. **Is the task a report?** ACoS reports and search term reports are the two kinds that the listing says the Amazon Ads MCP runs. A request for either one matches the description.

2. **Does the task call for a new campaign?** According to the listing, the MCP builds Sponsored Products, Sponsored Brands and Sponsored Display campaigns, so a campaign of any of those three types is covered.

3. **Does the task adjust a setting?** Budgets, bids, keywords and targets are the items that the listing says the MCP manages. Raising a budget or altering a bid belongs in this group.

4. **Is the user available to approve changes?** The listing states that each change is held until the user approves it. A plan that relies on changes going through without the user's sign-off does not fit that description.

A task that gets a yes to one of the first three questions sits inside the plugin's stated scope of creating, managing and reporting on Amazon Ads in Claude. Whenever the task involves a change, the approval condition in the fourth question applies as well.